# The `ZoomMtg` object: compatibility checks and language changes

The Zoom Meeting SDK for Web embeds Zoom meetings in web applications. In Client View, its full-page integration, the developer works through an object called `ZoomMtg`. The Zoom Meeting SDK Web skill, which belongs to the partner-built Zoom plugin in Anthropic's knowledge-work-plugins repository, shows two utilities built on that object. By the skill's own statement, Zoom Web Meeting SDK v3.11+ is the basis for its documentation.

One utility belongs at the start of a page's life. `ZoomMtg.checkSystemRequirements()` checks browser compatibility before initialization. The skill's example logs the result, reads the flags `isChrome` and `isFirefox` under `browserInfo`, and recommends those two browsers when both flags are false.

```javascript
// Check browser compatibility before initializing
const requirements = ZoomMtg.checkSystemRequirements();
console.log('Browser info:', JSON.stringify(requirements));

if (!requirements.browserInfo.isChrome && !requirements.browserInfo.isFirefox) {
  alert('For best experience, use Chrome or Firefox');
}
```

The other utility acts while the app is running, and it changes the language of the interface. A language selector on the page fires a `change` event, and the handler passes the chosen value through three calls in a fixed sequence: `ZoomMtg.i18n.load(lang)` first, `ZoomMtg.i18n.reload(lang)` second and `ZoomMtg.reRender({ lang })` last.

```javascript
// Change language at runtime
document.getElementById('language').addEventListener('change', (e) => {
  const lang = e.target.value;
  ZoomMtg.i18n.load(lang);
  ZoomMtg.i18n.reload(lang);
  ZoomMtg.reRender({ lang });
});
```

The arguments differ in shape. The two `i18n` methods receive the language value directly, while `reRender` receives an object with a `lang` property.